With `claude_tag_writes_not_enabled`, the Claude Tag API (beta, Claude Enterprise organizations only) is saying that your organization has read-only use of the API. The response has status `403` and the message:

```text
changes through the Claude Tag API are not enabled for this organization
```

The limit applies to the organization. To find out what your organization can change, ask your Anthropic account team.